**Telling a container skill reference from a Skill object in Ruby**

Beta Messages in Anthropic's Ruby SDK has a container skill reference made of three fields: `skill_id`, `type` and `version`. Separately, creating, retrieving or listing through `client.beta.skills` yields the Skill object itself. Release 1.67.0 of 2026-08-27 reassigned the class names for both. The reference became `Anthropic::Beta::BetaContainerSkill`, and its former name, `Anthropic::Beta::BetaSkill`, went to the Skill object. Older code that mentions `BetaSkill` therefore points at a different class after the upgrade.

```ruby
# Before 1.67.0                      -> Since 1.67.0
# BetaSkill (container reference)    -> BetaContainerSkill
# SkillCreateResponse                -> BetaSkill
# SkillRetrieveResponse              -> BetaSkill
# SkillListResponse                  -> BetaSkill
```